**Claude Opus 5.5 and Claude Sonnet 5.5 at their defaults**

Left at their default effort levels on the Claude Platform, Claude Opus 5.5 runs at `medium` and Claude Sonnet 5.5 at `high`; effort trades cost for intelligence. Anthropic ran both that way, twice each, on a 478-problem subset of the SWE-bench Pro coding benchmark in September 2026. Opus 5.5 solved about 5 percentage points more of the tasks, cost about twice as much, and did slightly more work per task than Sonnet 5.5. The subset's scores cannot be compared with the public leaderboard.